**Q: Claude Code finished writing up a plan for my refactor. What are my options now, and can I send it back if I don't like it?**

You can. In Claude Code's plan mode, where Claude researches and proposes changes before starting the work, Claude shows the finished plan and asks how you want to proceed. There are three choices:

- **Yes, and use auto mode** approves the plan and starts the work in auto mode, where a classifier model reviews actions instead of you. This label differs when auto mode is unavailable or the session started with bypass permissions enabled.
- **Yes, manually approve edits** approves the plan and has you review every edit one at a time.
- **No, keep planning** leaves you in plan mode so you can tell Claude what to change.

Pick the third option to send the plan back.